Nursing student Jonah is chatting with Claude on his Android phone about a study plan. Whenever the plan calls for a timed session or an early start, he leaves the chat and sets it up manually.

He can ask Claude instead. Claude on Android sets alarms and timers through the phone's Clock app, on all Claude plans. When Jonah writes "Set an alarm for 7 AM tomorrow," Claude automatically creates the alarm. When he writes "Start a 20-minute timer for my workout," Claude automatically starts the timer.

From that point the device's Clock app handles the alarm or timer, and Jonah receives notifications as normal when the alarm goes off or the timer ends. Reminders are a different feature: they are exclusively available on Claude for iOS, so Claude can't create them on Android.